**Worked example: watching a deployment with Claude Code**

Priya starts her afternoon in the terminal, in her service's directory. She worked on the rollout yesterday, so she resumes that conversation:

```bash
claude -c
```

She wants the service's status page checked repeatedly while the rollout proceeds. That calls for a scheduled task, a prompt that runs automatically on a recurring interval or once at a set time. Claude Code has three kinds. A cloud scheduled task would run as a cloud session, and a Desktop scheduled task would run on her machine through the Desktop app. She wants the checks inside the conversation she already has open, so she uses the session-scoped kind with `/loop`.

The status page is outside content, and web pages, like files and tool results, can carry prompt injection: hostile instructions meant to push Claude toward actions she did not ask for. The permission system and trust verification are among Claude Code's defenses. Her session is in auto mode, where a server-side probe also scans tool results for suspicious content and a classifier reviews actions.

At three she leaves for a meeting and continues the session from her phone with Remote Control, through claude.ai. Commands still execute on her laptop and the files stay there; a cloud session, by contrast, would run in a cloud sandbox.

Back at her desk, she forks with `--fork-session` to explore a rollback, keeping the history under a new session ID. Once the rollout finishes, `/clear` starts a new session, and the earlier one remains reachable through `/resume`.